Some instructions need repeating on each turn of an agent loop, yet the model should read just the latest copy. The Claude API handles this by clearing a system entry as soon as a user message comes after it in the conversation. An entry gets that treatment when it sits in `messages` with `"role": "system"` and carries `"clear_at": "next_user_message"`. Such an entry is called a turn-scoped system message. It is a beta feature that needs the `mid-conversation-system-clear-at-2026-08-21` header.